Every photo that the marketing lead at a small bakery chain picks seems slightly wrong: too cold in color, too glossy, not warm enough for a company whose packaging is all cream and terracotta. She has a written style guide but no quick way to apply it to a picture search.

According to its Claude marketplace listing, the Getty Images MCP server offers a feature called "Match visuals to your brand." A user shares brand guidelines and quickly finds options that fit the brand's palette, style, and tone. So she can put her guide into the Claude conversation and ask for images that suit it, rather than judging each result against the document by hand. The feature is available to those with an existing Getty Images Premium Access subscription or Editorial Subscription permission.